# **Allow for all tasks** on plugin server tools

**Allow for all tasks** is a choice in the Claude tab of Claude Desktop on 3P that saves a user's approval of a remote MCP server's tool. It is offered for any plugin, including one the organization didn't provide. Afterward, Claude uses the tool without asking in later **Manual** sessions and conversations; in **Auto**, the safety classifier still reviews each call. The approval lives on the device and covers that tool of that plugin's server at that address. Users remove it on the plugin's page under **Plugins**. Administrator settings take precedence over it.